**I'm new to Claude Managed Agents. I keep seeing "dreaming" mentioned next to memory, and I assumed it was a replacement for the memory feature. Have I got that right?**

No, dreaming extends memory and depends on it. An agent's memory store is the saved memory that the agent keeps. Dreaming reviews that store together with the agent's past sessions and looks for patterns across the two. Its output is a reorganized version of that memory. So there are two inputs, the past sessions and the existing memory store, and one result, the reorganized memory. Anthropic announced dreaming for Claude Managed Agents on May 6, 2026, as a research preview.